**Q: Can I rotate or relocate the openshell-policy ledger file once it gets large?**

No, it must never be rotated or moved. In the openshell-policy reference (anthropics/claude-quickstarts), a stop on Managed Agents sessions is a ledger entry, so it is only as good as that file. A missing ledger reads as "nothing is stopped", since a new host looks the same way. For a related reason, every `agentpolicy` command refuses to run without a config file: defaults would put the stop in a ledger that no dispatcher reads. `stop`, `resume` and `status` also print the ledger's path. The project's ARCHITECTURE.md names the real fix, keeping stops in a store of their own that fails closed once it has existed, and lists it as an open point.